When an application already knows a person's user ID and wants that person's record as a member of the organization, the Claude API has a dedicated call for the job. Sending a GET request to `/v1/organizations/users/{user_id}` brings back that one organization member. This endpoint is named Get User, and the lookup it performs is keyed on the user ID.